**Q: Same conversation, same earlier messages, but my cache hits vanished on turn three with Claude Opus 4.5. The only thing I touched was `budget_tokens`. Related?**

Yes, that edit is enough to cause it. Under extended thinking, the deprecated Messages API mode that sets `thinking.type` to `"enabled"` with a token budget, changing the budget from one request to the next makes cached messages miss the prompt cache. Identical message content doesn't prevent the miss. Decide on a single `budget_tokens` value when the conversation begins and send that value on every turn. If turn one used 10,000, turns two, three and onward should use 10,000 as well.